**At what point does downtime actually begin in a self-hosted Claude Managed Agents upgrade, and does it matter whether sandboxes or the server go down first?**

The maintenance window opens at the step where you stop running work. Extracting the new release and copying your settings into it happen before the window.

Order matters: sandboxes go first, while your server is still running. If the server is already down when sandboxes stop, they lose any memory store files that they haven't saved. On Kubernetes, that means stopping the dispatcher and ending the sandbox pods before scaling the servers to zero. On Docker Compose, it means stopping the `sandbox` service and leaving the rest of the stack up.